Before quoting a client a per-document price, the vendor of a patent-search assistant notices that the eval harness's cost total for a run disagrees with a calculation made from the Claude API's billing rules.

Both figures can describe the same run. The Claude API bills cached tokens by exact token counts from the cache breakpoints, while a harness's cost ledger may count cache reads and writes another way, so the reported cost can differ materially across accountings. In one measured migration, a reduction of 43% against the old-model baseline on the harness ledger became about 40% once both arms were re-priced the way the API bills cached tokens.

The vendor checks how the ledger prices cache reads and cache writes before quoting any absolute cost. The price of a cache read differs by model, so no single figure applies to every model tested.